The Claude Enterprise plan offers configurable data retention. Two roles, Primary Owners and Owners, can set a retention period, and the period they set is organization-wide. This control is one of the configuration choices that Anthropic lists for lawyers and legal teams who are deciding how to deploy Claude with client confidentiality in mind.